To get from an agent to the GitHub API, one Claude Agent SDK recipe in Anthropic's claude-cookbooks repository routes through a Docker container. The path runs from the GitHub MCP Server into the container and from the container out to the API. Its sequence diagram labels the agent's first message to the MCP server "Connect via Docker". The recipe built on this Docker-based route is the Observability Agent.